How many years should a discounted cash flow (DCF) forecast cover? A mature, stable business can be modeled over 3 years, and a high-growth company with a longer runway calls for 7-10 years. Most analyses use the standard length of 5 years. That guidance on choosing a projection period belongs to the `dcf-model` skill, which Anthropic publishes in the model-builder agent plugin of its anthropics/financial-services repository.